**Q: No grader is perfect. How many wrong verdicts can I live with before paying for the full run of my Claude API eval?**

Roughly one in ten. Spot-check the failures: read a handful of outputs that the grader (the function that scores them) marked wrong, and count those that look like grader errors, such as a correct answer rejected. If more than about one in ten do, fix the grader before any full pass. With 10 failures read and 3 that look like the grader's mistake, for example, you are over the line. Running anyway means the eval partly measures which variant matches the grader's blind spots, so a winning variant may owe some of its lead to those errors.